**My `query_database` tool returns thousands of rows per territory, but all I want is the best-selling one. What's a good way to set this up on the Claude API?**

Use programmatic tool calling, which lets Claude call your tool from code in a code execution container. Add the code execution tool (`code_execution_20260120` or later) and set `"allowed_callers": ["code_execution_20260120"]` on `query_database`. Claude can then write a Python loop like this:

```python
regions = ["West", "East", "Central", "North", "South"]
results = {}
for region in regions:
    rows = json.loads(await query_database({"sql": f"<sql for {region}>"}))
    results[region] = sum(row["revenue"] for row in rows)

top_region = max(results.items(), key=lambda item: item[1])
print(f"Top region: {top_region[0]} with ${top_region[1]:,} in revenue")
```

The rows are summed in code, and only the top region is printed. State in the tool description that it returns JSON rows. Claude Haiku 4.5 doesn't support this feature.